**Q: I found two Python snippets online that both define "tools" with a decorator, but one describes params with `Field(...)` and the other passes in a dict. Which one is wrong?**

Likely neither; look at the imports to see which SDK each snippet uses. Two similar-looking decorators exist, and they are easy to mix up.

The MCP Python SDK has `@mcp.tool`, which generates the schema from the function signature. There you see parameters like `doc_id: str = Field(description="Id of the document to read")`.

The Claude Agent SDK has a separate `@tool` decorator for custom tools, which expects an explicit `input_schema` argument. In Python that is a dict such as `{"latitude": float}` or a full JSON Schema dict.

Whenever you read tool code from elsewhere, check the imported SDK first, then apply that SDK's way of declaring inputs.